An optimizer hunting for a cheaper Claude configuration can be checked against its own expectations only if it writes them down first. So each round's proposal commits, per tested cell, to a best guess and an 80% range for score and again for cost. When results fall outside those ranges, the following round's ranges move and grow wider. The proposal also states which outcomes would prove a lever, such as a prompt edit, dead. Those stated outcomes are the named falsifiers.